Claude User, identified as `roles/claude.user`, starts with all the permissions of `roles/claude.viewer` and adds every remaining permission on workspace resources in Claude Models on Google Cloud (Anthropic managed). Among the additions are `messages.create`, `messages.countTokens` and `environments.processWork`. The permissions checked on the Anthropic organization are not part of this predefined IAM role; they come with `roles/claude.admin`.